**Why a very small Claude eval gives jumpy scores**

Suppose an eval for a Claude app has ten cases, and one of them passes on some runs and fails on others. That one case moves the pass-rate by ten points with no change to the app at all. A developer comparing two prompts could mistake this swing for a real effect. The cause is too small an input set, which is why a first eval should contain at least about fifteen inputs.